**Q: Can I just tell Claude Fable 5.2 "answer directly, don't deliberate" so simple lookups come back faster? We run at `high` effort.**

That instruction is unlikely to do it. In Anthropic's testing, telling Claude Fable 5.2 to answer directly without deliberating didn't stop it from thinking at `medium` effort and above.

What you're seeing is expected behavior. At `high` and above, Claude Fable 5.2 thinks before almost every reply, and that includes a reply to a plain greeting. The control that addresses it is the effort level, which sets how much the model thinks, how long a turn takes, and how many tokens it uses. When basic requests are slow or cost more than you'd like, run those turns at a lower effort.